**`/goal` in Claude Code 2.1.354**

`/goal` is the Claude Code command for giving Claude a goal, and version 2.1.354 (December 21, 2026) improved it in three ways. The text could be up to 8,000 characters long, where the earlier maximum was 4,000. Claude stopped sooner once the goal was met. And when nothing but a limit, such as "or stop after 20 turns", had ended the goal, it said so.